`external_key_id` is the only path parameter of the Claude API's beta Update External Key endpoint, `POST /v1/organizations/external_keys/{external_key_id}`. It is a string that holds the ID of the External Key, the organization's CMEK config, and its maximum length is 2048. An ID looks like `ekey_01SDCCSbTxrXDpWc1phhtcfK`. The endpoint also accepts an `anthropic-version` header, which is an optional string.